Variant B outperforms A in an A/B test, a metric shifts after a product change, or enterprise customers appear to be retained at a higher rate than others. Each of these situations raises the same question of whether the gap is probably real or might just come from random chance. The statistical-analysis skill, part of the Data Analyst plugin in anthropics/knowledge-work-plugins, names these three as common scenarios and directs Claude to use hypothesis testing when that question needs an answer.